**Q: I'm new to Claude Code in VS Code and watching it run shell commands. How can I tell whether they're sandboxed, and can I exclude a particular command?**

Use the **Sandbox** entry in the command menu of the Claude Code VS Code extension. Type `/` in the prompt box to open the menu, then select it. The entry requires extension version 2.1.280 or later.

It does three things: it shows whether Claude's Bash commands run sandboxed, it lets you switch the sandbox mode, and it lets you add excluded commands. If your extension is older than v2.1.280, update it first.